**`alwaysStartWithDefaultModel` turned off**

With `alwaysStartWithDefaultModel` off, Claude Desktop on 3P (third-party, key available since version 2.110.0) lets users keep their last model choice until another model becomes the first entry of `inferenceModels`, the model list. That model replaces their picks when they next open Claude, and they can pick again. Three exceptions apply. If the new first model is of the earlier one's family, such as a newer Claude Sonnet, picks of other families stay. In Code, a folder keeps the model last picked there. A pick can also stay if the two names differ in more than the model, such as in `eu.`.